Only a short list of clients should be able to connect to Claude Code's self-hosted Agent Proxy in Kubernetes. Runners, or a TLS terminator placed ahead of the proxy, may reach the proxy's listener. Monitoring, probes and load balancer health checks may reach the health listener. Where runners live outside the cluster and arrive through an internal load balancer, its source rules must additionally be narrowed to their network. The Kubernetes object that enforces the pod's inbound limits is a NetworkPolicy, and the cluster's network plugin has to enforce it for both IPv4 and IPv6.